To find which thinking block broke after compaction on the Claude API (beta), read the start of the 400 error message, where the path of the first failed block appears. The error says the block is bound to a different conversation, meaning it did not pass the preserved-thinking prefix check on a model such as Claude Fable 5.1. When every block holds, the status is 200 and `input_transformations` comes back empty, which also rules out dropped blocks. This reading applies to a request sent with `thinking.block_binding.prefix_mismatch_behavior` set to `"error"`.